A chart that drops shows that something happened but gives a product team nothing specific to act on. To move from correlation to a causal hypothesis, have Claude Cowork look at the changelog and Linear for the period in which the metric moved. In Claude Academy's metrics narrative prompt, the instruction for this is "check it against what shipped in the same window."